*From a team lead with a demo coming up:* I just edited a custom Skill in claude.ai. I figured it would keep working while the security check runs in the background. Right?

**Answer:** It won't. When a Claude Enterprise organization has Plugin security scanning turned on, the scan status controls whether the Skill can be used:

| Scan status | Can members use the Skill? |
| --- | --- |
| Not yet complete | No, it is blocked |
| Failed | No, it is blocked |
| Passed with a warning | Yes, behind a caution notice |

Your edited Skill stays unavailable until its scan finishes. Should it fail, an organization owner can allow some failed Skills, and so can a member whose custom role can manage **Libraries**. That option covers some failures, not all of them.